No particular hash function is required when a platform supplies hashed forms of a customer's email address or name on a Claude API user profile. The platform does the hashing itself, and Anthropic handles each result as an opaque string. The length limit is a minimum of 1 and a maximum of 255 characters. The hashed email goes in `external_user_details.email_hash`, and the hashed name goes in `external_user_details.name_hash`.